**Exact order of operations in the Python async tool tutorial's teardown, please.**

Anthropic's "Build an async tool loop" tutorial for the Claude Messages API uses this code:

```python
def end_running_calls() -> None:
    unsent = take_finished(0)
    stopped_text = (
        "This tool call was stopped before it finished. Its outcome is unknown."
    )
    for tool_use_id in running:
        unsent.append(
            {
                "type": "tool_result",
                "tool_use_id": tool_use_id,
                "content": f"{packages[tool_use_id]}: {stopped_text}",
                "status": "failed",
            }
        )
    running.clear()
    packages.clear()
    stop.set()
    executor.shutdown(wait=False, cancel_futures=True)
    if unsent:
        add_results(unsent)


try:
    run_loop()
finally:
    end_running_calls()
```

Finished results are gathered first with `take_finished(0)`, and then each ID in `running` gets one failed `tool_result`. Next, `running` and `packages` are cleared, `stop` is set, and the executor shuts down. `add_results`, the helper that writes results into the history, runs last and only when `unsent` holds something. The `finally` block makes all of this run however `run_loop()` ends.